Rosa, a data engineer at a museum, has stored documents nested several folders deep. She wants her lookup to consider only what sits immediately inside one folder, not everything beneath it.

The `depth` field does this. In the Anthropic Terraform provider (public beta), the `anthropic_beta_memory` data source reads a memory, a text document at a path in a memory store, and its `find_one_by` attribute accepts `depth`, a Number that sets how far below `path_prefix` to list. The default is `0`, which lists every memory below the prefix. Passing `1` lists only the direct children, and deeper memories are then grouped into `memory_prefix` items. Rosa sets it to `1`.

```hcl
data "anthropic_beta_memory" "top_level" {
  memory_store_id = "memstore_..."
  find_one_by = {
    path_prefix = "/notes/"
    depth       = 1
  }
}
```